**Q: New to this. When I register my identity provider with Anthropic for workload identity federation, how does Anthropic get the keys to check my tokens' signatures?**

The `jwks` field decides that. JWKS stands for JSON Web Key Set, the issuer's signing keys. In a request to the Claude API's beta Create Federation Issuer endpoint (`POST /v1/organizations/federation_issuers`), `jwks` takes one of three shapes, selected by its `type`:

- `discovery` resolves keys through the issuer's OIDC discovery document.
- `explicit_url` fetches keys from a fixed JWKS URL.
- `inline` uses a static key set that you provide.

Leaving `jwks` out gives you OIDC discovery by default. With `discovery` and no `discovery_base` set, the issuer URL must be publicly reachable over HTTPS.